Kwame runs IT for a publishing house and has picked the Enterprise Admin Console, the organization settings that Anthropic hosts on claude.ai, to configure Claude Desktop on third-party (3P). He has two questions: must he still build a device policy, and can he forget about the policy that his predecessor left on the editors' Macs?

He doesn't need to build one. A Claude Desktop on 3P deployment that uses the console requires no MDM (mobile device management) profile, because the app downloads each user's settings after sign-in with a work account.

The leftover profile still deserves attention. A profile on the device can decide some settings even when the console is in use, and it can keep the device off the console. If an editor's Mac doesn't follow the console's values, Kwame should check which profile is installed on it.